To find out which Claude API tools are safe for patient data, a developer at a hearing-aid clinic network writes a probe script. It sends a dummy request with each tool from an organization that has a zero data retention (ZDR) arrangement, then adds every tool that returns an answer to an approved list.

The script measures the wrong thing. A ZDR arrangement doesn't block a feature just because the organization's Business Associate Agreement (BAA) leaves it uncovered. The web fetch tool shows this: it is rated "Yes" for ZDR and "No" for HIPAA, the HIPAA Implementation Guide marks it as not covered, and a ZDR arrangement doesn't block it.

A successful response is therefore no proof of coverage for protected health information (PHI). The approved list should be built from the BAA, the guide at https://trust.anthropic.com/resources, and Anthropic's feature eligibility tables.